**`dict[str, BetaManagedAgentsAgentMessageEvent]` as the preview map**

`dict[str, BetaManagedAgentsAgentMessageEvent]` is a Python type for the map that holds in-progress previews in Claude Managed Agents (beta). Keys are event IDs, and values are `agent.message` snapshots built from streamed deltas.

```python
previews: dict[str, BetaManagedAgentsAgentMessageEvent] = {}
```

The application owns this map and folds each delta into the entry for its event `id`, because the Python accumulator helper does not key previews by ID. TypeScript and PHP code must keep an equivalent map.